**Our dataset labels rows `dev`, `holdout` and `training`. Can I copy those straight into hillclimb's `split` field?**

Those names won't fit. On an `Example` (one test case in hillclimb's schema v2 `state.json`), `split` accepts exactly three values: `"train"`, `"val"` and `"test"`. Your adapter needs to translate your labels into those, or leave `split` off, since the field is optional. If you want the original label preserved, put it in `meta`, an optional object meant for arbitrary sidecar data with whatever keys and values you choose.

```json
{
  "id": "q-208",
  "prompt": "Convert this recipe to metric units.",
  "split": "val",
  "meta": { "original_split": "dev" },
  "results": {}
}
```